A recipe chatbot in C# keeps a running history so that follow-up questions such as "can I halve it?" make sense. Its developer has been rebuilding each of Claude's replies by hand, inspecting every piece of the answer before storing it, and wants something shorter.

In the Claude C# SDK, a response holds content blocks, and an assistant turn in the history takes `ContentBlockParam` values. Each response block exposes `Json`, and the `ContentBlockParam` constructor accepts it, so one LINQ expression converts the whole reply.

```csharp
List<MessageParam> messages = [new UserMessageParam { Content = "Give me a pancake recipe." }];
var first = await client.Messages.Create(new MessageCreateParams
{
    Model = "claude-opus-5-6", MaxTokens = 1024, Messages = messages,
});

messages.Add(new AssistantMessageParam { Content = first.Content.Select(b => new ContentBlockParam(b.Json)).ToList() });
```

The program needs `using System.Linq;` for `Select` and `ToList`. After this line, the next `UserMessageParam` can be added to the same list.